**Reviewing vulnerabilities without leaving the coding session**

Yuki builds mobile apps for a fitness brand and spends her day in Claude Code. To check reported vulnerabilities she switches to the browser, copies the text of each one, and pastes it back into her session.

The Claude Security connector (MCP) removes the copying. Claude Security, in beta for Enterprise plans, scans codebases and records each vulnerability as a finding. With the connector, both Claude and Claude Code can list and read her projects and findings. They can also resolve or reopen a finding when she asks. Yuki can write "List the findings in my workout-app project," read through them in the session, and later say "Resolve the finding about the token storage." If she closed one too early, asking to reopen it works the same way.